`{"type": "completed"}` as the `result` of `workflow_run.status_ended` carries a modest claim in Claude Managed Agents (beta): the dynamic workflow finished. Whether the work passed is a separate question that this value doesn't answer. Phase events are equally limited, since `workflow_run.phase_started` and `workflow_run.phase_ended` indicate which phase is open and nothing about whether its work got done. Even a run with this result may have skipped phases from its `phases` list, and a phase that never starts generates no events.